`rbac_group_ids` is an optional field on Claude Enterprise invite creation (`POST /v1/organizations/invites`) that lists groups to assign when the person accepts. It is the Admin API route for someone who has not joined yet, since the add-group-member endpoint works only for existing organization members. A non-empty list requires `write:rbac_groups` in addition to `write:members`. A Python SDK example:

```python
client = anthropic.Anthropic()

invite = client.organization.invites.create(
    email="newhire@example.com",
    role="managed",
    rbac_group_ids=["rbac_group_01UvWxYzAbCdEfGhIjKlMn"],
)
```